Before appending a change to Claude's available tools, an application should check what comes immediately before it in `messages`. If the preceding turn is a paused turn, the change cannot go there. The ordinary placement rules for mid-conversation system messages have to be met as well, since the change travels inside a `role: "system"` message. Both limits cover messages holding `tool_addition` blocks, which offer a tool, and `tool_removal` blocks, which withdraw one. They are part of the Messages API beta known as mid-conversation tool changes, enabled by a beta header.